**Having Claude for Desktop launch a uv-based MCP server**

For Claude for Desktop to start a Python Model Context Protocol (MCP) server with `uv --directory /ABSOLUTE/PATH/TO/PARENT/FOLDER/weather run weather.py`, that command is split into parts in `claude_desktop_config.json`. The program, `uv`, goes in `command`; the four remaining pieces go in order in `args`. The key that wraps them under `mcpServers` becomes the server's name, here "weather". The Windows version differs only in the path:

```json
{
  "mcpServers": {
    "weather": {
      "command": "uv",
      "args": ["--directory", "C:\\ABSOLUTE\\PATH\\TO\\PARENT\\FOLDER\\weather", "run", "weather.py"]
    }
  }
}
```